# Sorting Security posture controls into work queues with TypeScript

A team that fixes settings and a team that handles attestations need different lists from the Compliance API's Security posture response. This TypeScript function takes one entry of `controls` and picks a queue from its `status` (the reason for the result) and `rating` (the result).

```typescript
type Control = { status: string; rating: string; current_value: string | null };

function queueFor(c: Control): string {
  if (c.status === "not_evaluated") return "could-not-read";
  if (c.status === "attestation_not_enabled") return "no-action";
  switch (c.rating) {
    case "passed":
    case "descriptive":
      return "no-action";
    case "not_attested":
      return "needs-attestation";
    case "failed":
      return c.status === "failed" && c.current_value === null
        ? "manual-failed"
        : "failed";
    default:
      return "not-passed-unknown-rating";
  }
}
```

1. **Switch on `rating`.** New `status` and `rating` values can be added. An unfamiliar status is counted by its rating, and an unfamiliar rating is read as not Passed, which the `default` branch does.
2. **Separate the unreadable from the irrelevant.** Three statuses are rated `descriptive`. With `not_evaluated`, the control's setting could not be read, or another setting that decides whether the control applies could not be. With `not_applicable`, the control does not apply to the organization. The status `descriptive` marks an information-only control, which is reported without being rated and never shows an attestation.
3. **Infer the kind of control.** No field labels a control automatic, manual or information-only. Both automatic and manual controls can report `failed`, and a `null` `current_value` picks out the manual ones. Any kind can report `not_applicable` or `not_evaluated`.
4. **Let `review` land among the failures.** It means that an automatic control's current value is looser than the recommended one, so it is rated `failed`. It is unrelated to the attestation state `review_due`. The passing automatic comparisons are `passed` (meets), `matches_profile` (equals) and `exceeds_baseline` (stricter).